An existing chat and a newly started chat can be counted under different session rules during a gradual rollout, because existing chats can switch later than new ones and every chat stays on the old rule up to its own switch. Anthropic described this rollout on Nov 20, 2026, when it announced the new session-counting rule of the Claude Enterprise Analytics API for Chat and Cowork unified.